A university's computing administrator must ensure that Claude Code in the teaching labs either isolates its shell commands or refuses to launch. The labs mix Macs, Linux workstations, and some Windows PCs.

Managed deployments that require sandboxing can put two keys in `managed-settings.json`:

```json
{
  "sandbox": {
    "enabled": true,
    "failIfUnavailable": true
  }
}
```

The first key turns the Bash sandbox on. The second makes Claude Code exit with an error when the sandbox fails its startup check for platform support and dependencies. The administrator has to plan for one consequence: on a platform the sandbox doesn't support, Claude Code doesn't start with this key on. The sandbox runs on macOS, Linux, and WSL2, so the Windows PCs need their own rollout decision.

`sandbox.failIfUnavailable` can go in any settings file, with limits on project and local settings. A value in managed settings is the one that applies.